While drawing an architecture diagram for a screenwriting assistant, a developer reaches a box that she cannot label. Her organization wants copies of prompts and replies to land in its own cloud account, and she needs to know which Claude Platform setup does that.

The match is Enterprise Frontier Safeguards (EFS), launched in beta on November 23, 2026. EFS is Zero Data Retention (ZDR) for eligible organizations that use Claude's most capable models. Anthropic doesn't retain the prompts and responses. Encrypted copies of them, called Sealed Safety Data, go to a bucket in the organization's own cloud account, and that bucket is the box on her diagram.

One exception changes the drawing. A workspace on Anthropic-managed storage is not on EFS, because Anthropic itself stores that workspace's Sealed Safety Data. The EFS Setup guide explains how to get access.